**Custom skills in Claude.ai**

Claude.ai (the Claude apps) accepts custom skills, which are instructions that extend Claude for specific tasks, through Settings. Using them requires a Pro, Max, Ultra, Team or Enterprise plan with code execution enabled. According to Anthropic's guide to creating Skills, dated November 19, 2025, skills uploaded there are individual to each user. They are not shared organization-wide, and admins cannot manage them centrally.